Reading through the publish calls in the Claude for Manufacturing plugin, an IT administrator sees a database setting on the first call and nothing on later ones, and suspects a mistake. The difference is intended.

When a skill creates a live dashboard, its `Artifact` publish declares:

```
capabilities: {db: {}}
```

On an update, the skill omits `capabilities` so the page keeps what it already has. The `db` declaration gives the dashboard's records, the stored history of production days or NCRs (nonconformance write-ups), somewhere to live. It is not there so the page can read them. The skill reads the records during its run and bakes the computed numbers into the HTML, and the published page never calls the database when opened.